**Where sticky routing does not reach**

Sticky routing, the server-side fallback behavior that might send a conversation's later create requests straight to the fallback model for about an hour, has firm limits on the Claude API. A continue request on a message thread (beta), which sends only new messages plus the previous response `id`, never starts it and never uses it. It also doesn't apply at all when the organization or workspace uses zero data retention or customer-managed encryption keys.